**Scenario: variable effort in a tutoring chat built on the Claude Messages API**

A developer builds a multi-turn tutoring app. Long lesson material sits at the start of the prompt and is served from the prompt cache. She wants a different effort level for some student questions than for others.

Her first draft changes the top-level effort whenever a hard question arrives. A colleague says this is safe, citing a report that a first-party Claude product keeps its cache through such changes. She does not accept the report as proof. First-party product surfaces use a different serving path from API customers, so a claim about cache retention needs confirmation from a probe on the API side.

She then compares her options. A mid-conversation change to the top-level effort can invalidate the cache in whole or in part. The per-message form of effort preserves the cache, but only on models and `thinking` settings that accept it. She checks that her model and `thinking` setting qualify and switches to the per-message form.

To confirm the result, she reads the usage fields in responses. She first records how they look while the cache loop is healthy, including a nonzero `cache_read_input_tokens`. That baseline lets her recognize a drop later. Her team's rule for a drop in cache reads is to trace it to the specific invalidator, whether that proves to be an effort change or something else, and to check the fields again after the fix.